**What Claude Code v2.1.304 or later does for skills when it compacts**

On Claude Code v2.1.304 or later, information about the available skills is put back into context after a long conversation has been summarized. The list is built again from the skills that currently exist and loaded into the compacted context. The items being rebuilt are the skill descriptions, and that version is the minimum required for this reload after compaction.